The Connectors API is a beta part of the Claude API, and it includes Delete Connector Request Block (`DELETE /v1/organizations/connector_request_blocks/{directory_connector_id}`), which removes an organization's block on requests for a directory connector. Access is limited to Claude Enterprise organizations. Two kinds of organization are excluded: Claude Platform (Claude Console) organizations, and organizations that have HIPAA readiness enabled. Requests to the delete endpoint must send the beta header `anthropic-beta: ce-connectors-2026-09-16`.